**Q: If `CanStartRecording` fails in my Zoom Windows app, I just ask the host for permission whatever the error is, correct?**

No, the request goes out for one specific error. The Windows local recording example in the partner-built Zoom plugin (anthropics/knowledge-work-plugins) splits the result of `CanStartRecording(false, 0)` three ways. `SDKERR_SUCCESS` means recording can start. `SDKERR_NO_PERMISSION` triggers `RequestLocalRecordingPrivilege()`, which asks the host, and the function returns false for now. Any other error is logged as being unable to record, with no request sent.

```cpp
SDKError err = g_recordController->CanStartRecording(false, 0);

if (err == SDKERR_SUCCESS) {
    return true;
} else if (err == SDKERR_NO_PERMISSION) {
    g_recordController->RequestLocalRecordingPrivilege();
    return false;
} else {
    std::cerr << "Cannot start recording: " << err << std::endl;
    return false;
}
```

The variable `g_recordController` points to the Meeting SDK's `IMeetingRecordingController`.